On Monday, Tomás connected Claude Code to a tool while working in his web shop's repository, typing `claude mcp add` with no extra options. On Tuesday he opened a different repository and the tool was missing. A colleague who cloned the shop repository didn't see it either.

Nothing broke. An MCP server, the connection that gives Claude Code access to an outside tool, is added at local scope unless you pick another scope. Local scope has three properties:

- The server loads only in the project where it was added.
- It stays private to the person who added it.
- Claude Code stores it in `~/.claude.json`, under that project's path.

That explains both symptoms. If Tomás wants the server in all his own projects, he can add it with `--scope user`. If the colleague should get it, `--scope project` writes it to a `.mcp.json` file that can be committed.